Putting tokens into Claude's prompt cache carries a premium of roughly 1.25×, whereas getting them back out is billed at a discount whose size depends on the model. A cost estimate for a Claude API request therefore has to price the two groups separately. The response's `usage` object supplies both counts: discounted tokens served from cache are in `cache_read_input_tokens`, and tokens charged the write premium are in `cache_creation_input_tokens`.